A controller at a mid-sized company wants a checklist of which profit and balance lines to emphasize before sending a model to lenders.

The formatting reference of the 3-statement-model skill, in Anthropic's anthropics/financial-services repository, names them, because bold totals and subtotals separate aggregated figures from individual line items. On the Income Statement (P&L) tab the bold rows are Gross Revenue, Total Cost of Revenue, Gross Profit, Total SG&A, EBITDA, EBIT, EBT and Net Profit After Tax.

On the Balance Sheet tab they are Total Current Assets, Total Non-Current Assets, Total Other Assets, Total Assets, Total Current Liabilities, Total Non-Current Liabilities, Total Equity, and Total Liabilities and Equity.

That makes eight rows on each tab. The lists are non-exhaustive, so the controller also bolds any other total, subtotal or summary row.